# Worked example: 4.5-generation retirement dates across platforms

A company calls Claude Opus 4.5 and Claude Sonnet 4.5 through several platforms and wants to know when each deployment stops working. Retirement means that the model is no longer available and requests to it fail. The answer depends on who operates the platform.

**Deployment A: Claude Opus 4.5 on Claude Platform on AWS.** Anthropic operates this platform. The model retires there on January 22, 2027, the same day as on the Claude API and on Claude Models on Google Cloud (Anthropic managed).

**Deployment B: Claude Opus 4.5 on Microsoft Foundry, two Azure subscriptions.** The production subscription sent requests to the model in December 2026. Because those requests came before January 22, 2027, its retirement date is February 22, 2027. A second subscription sends no requests to Claude Opus 4.5 before January 22, 2027, so January 22, 2027 is its date.

**Deployment C: Claude Opus 4.5 on Claude Models on Google Cloud (Google managed).** This platform is partner-operated, as is Amazon Bedrock. Partners set their own schedules, so the company looks up the date in that platform's model table.

**Deployment D: Claude Sonnet 4.5 on the Claude API.** `claude-sonnet-4-5-20250929` was deprecated on September 30, 2026 and retired on Anthropic-operated platforms on November 30, 2026. This deployment already fails. The fix is to move to `claude-sonnet-5-6`, following the Claude Sonnet 5.6 migration guide.

**Deployment E: Claude Sonnet 4.5 on Amazon Bedrock (`bedrock-runtime`).** Here the model remains available with deprecated status, meaning that it functions but is no longer recommended. The November 30, 2026 retirement covered Anthropic-operated platforms, which do not include Amazon Bedrock.